**True or false: four claims about Claude tool use in Python**

Each statement concerns a program that uses the Anthropic Python SDK and the Claude Messages API with a tool named `create_calendar_event`. A `tool_use` block is Claude's request to run a tool, and a `tool_result` block carries the output back.

**1. "The API key has to be passed to the client constructor."** False. These two lines are enough, because the client picks up `ANTHROPIC_API_KEY` from the environment:

```python
import anthropic

client = anthropic.Anthropic()
```

**2. "Every property listed in `input_schema` is mandatory."** False. `input_schema` is a JSON Schema object that describes the arguments Claude should pass. The calendar tool lists `title`, `start`, `end`, `attendees` and `recurrence` as properties, and `"required": ["title", "start", "end"]` makes only the first three compulsory. The other two are optional.

**3. "`response.content[0]` is a safe way to reach the tool call."** False. Text blocks might come ahead of the `tool_use` block, so its position can't be assumed. Search by type, and then read the fields:

```python
tool_use = next(block for block in response.content if block.type == "tool_use")
print(tool_use.name, tool_use.input, tool_use.id)
```

**4. "Tool output travels in a user message, even though no person typed it."** True. The `tool_result` block is an element of the `content` array in a message whose role is `"user"`. A Python dict can be turned into a string with `json.dumps` for the block's own `content`:

```python
import json

result = {"event_id": "evt_123", "status": "created"}
result_message = {
    "role": "user",
    "content": [
        {"type": "tool_result", "tool_use_id": tool_use.id, "content": json.dumps(result)}
    ],
}
```